**How to start talking to Claude in a Claude Code session**

Talk to Claude is the option in Claude Code that opens a voice conversation with Claude. These steps cover what to check beforehand and what happens after you select it.

1. **Confirm your plan.** Voice conversations are in beta, and the beta is offered on the Pro, Max, Ultra, and Team plans.
2. **Open Claude Code on web or desktop.** Those are the two places where Anthropic has announced voice support for Claude Code.
3. **Go to a session.** You do not have to pick between cloud and local for the sake of voice, because both cloud sessions and local sessions support it.
4. **Select Talk to Claude.** This starts the voice conversation in that session.
5. **Say what you want done.** Claude Code does what you ask, reports back, and keeps the conversation going.

As an example, take a developer on the Max plan who has a local session open in Claude Code on desktop. She selects Talk to Claude and speaks a request. Claude Code carries out the request, tells her how it went, and continues the conversation. A colleague on the Team plan who works in a cloud session in Claude Code on web starts the same way, by selecting Talk to Claude. For both of them the feature is a beta.